**Briefing: Two Additions to Claude Managed Agents, May 19, 2026**

Anthropic announced on May 19, 2026 that Claude Managed Agents, part of the Claude Platform, could from that day operate in a sandbox the customer controls and connect to the customer's private Model Context Protocol (MCP) servers. The two features launched at different stages of release.

**Self-hosted sandboxes (public beta).** A sandbox is the environment where an agent executes its tools. A self-hosted sandbox places that environment on infrastructure the customer controls or with a managed sandbox provider. Code execution, sensitive files, packages, services and data remain inside the enterprise perimeter.

**MCP tunnels (research preview, access by request).** A tunnel links an agent to MCP servers located in a private network and keeps those servers off the public internet. Through it, an agent can call internal databases, private APIs, knowledge bases and ticketing systems as tools. Support for tunnels covers the Messages API as well as Managed Agents. Organization admins manage them in the Claude Console, under workspace settings.

**How the two fit together.** One feature concerns where tools execute, and the other concerns which services an agent can reach. With both in use, the execution sandbox and the services the agent contacts run within the boundaries the enterprise has already established, subject to its own security and runtime controls.

At announcement, an organization that wanted MCP tunnels had to request access first, while self-hosted sandboxes were offered as a public beta.